**When a daily brief does not arrive: check the spending cap**

An empty Slack channel on a morning when Anthropic's daily-brief agent should have posted can mean the run used up its budget. Hitting the limit makes the run pause instead of fail, so the place to look is the list of the deployment's runs in the Console. This Claude Managed Agents quickstart allows $5.00 per run, a figure its README recommends lowering once a week of real runs has passed. The cap is written in cents, as a string, in `deployment.md`: `amount: "500"`.